# Briefing for a cost analyst: two surprises in Claude prompt caching reports

Usage exports from Claude API applications with prompt caching contain two patterns that are easy to misread. One makes a request look smaller than it was, and the other adds input that nobody marked for caching.

**Tiny `input_tokens` values.** The field named `input_tokens` covers only the tokens after the last cache breakpoint, the final position up to which a prompt is cached. Consider this row:

| `cache_read_input_tokens` | `cache_creation_input_tokens` | `input_tokens` |
| --- | --- | --- |
| 100,000 | 0 | 50 |

The request processed 100,050 input tokens. A short user message accounts for the 50, the other 100,000 came out of the cache, and nothing was newly written. Such a row is normal when caching works well. Any report on costs or rate limits should carry all three columns and their sum.

**Reasoning that returns as input.** With thinking enabled, responses include thinking blocks. Engineers may say, correctly, that they never placed `cache_control` on those blocks, since a thinking block cannot be marked that way. The blocks are cached anyway, as part of the request content, when a follow-up call delivers tool results and passes the thinking back to continue the conversation. This happens even in requests with no explicit `cache_control` markers.

Once read from the cache, those thinking blocks count as input tokens in the usage metrics. A forecast for a tool-using application with thinking therefore needs a line for cached thinking in both its cost calculation and its token budget. Price the cache reads per model, because the read price differs between models.